# How to turn on Shortened session length in a Claude Enterprise organization

Shortened session length caps how long users in an organization stay signed in to Claude. These steps apply to Enterprise plans.

## Before you start

Check your role. You need to be an Owner, a Primary Owner, or a member with a custom role that has the Identity & Access permission set to "Can manage." Console Admins have the same feature, but they configure it in Console, with a different list of durations.

## Steps

1. Log in to your Enterprise organization with one of those roles.
2. Find the Security section.
3. Next to Shortened session length, click "Enable."
4. Pick a duration from the dropdown. The Enterprise choices are 1 day, 7 days, 14 days and 28 days.
5. Click "Enable" to confirm the selection.

## What your users will notice

The limit applies to sessions that already exist, not only to future ones. Any session older than the duration you selected expires immediately. The remaining active sessions expire no later than the selected duration. Everyone whose session expires is directed to sign in again.

Suppose you choose 14 days. A colleague whose session began 20 days ago loses it right away and is sent to sign in. Another colleague, who signed in three days ago, is not cut off at that moment, and that session expires no later than the 14-day duration. Choosing 1 day instead would end both of those sessions at once, since each is more than a day old.